**A download that starts and finishes within one browser call**

A small file arrives before the click that triggered it returns. Reporting both `download_started` and `download_completed` for that `download_id` in one block makes the Claude API reject the browser use request, so only the completion is sent. Related mistakes fail too: putting `size_bytes` on a `download_started` entry (a field that type doesn't declare), announcing a `tab_opened` for a tab missing from `tabs`, or sending an empty array when no event occurred. Absence of news is shown by omission, either of the `browser_state` block or of its `state_changes` field.